**Some plugins appeared in my Claude Desktop without me doing anything, others I had to add, and one my manager mentioned isn't there at all. What's going on? We use Claude for Government.**

Administrators decide how each plugin reaches you. One they have set to install automatically arrives already installed, which explains the ones you never added. One they offer as an optional choice sits in the available list and stays there until you install it yourself, by opening it under **Plugins** and clicking **Add**.

As for the missing one, Claude for Government has no public marketplace to search, so take it to your organization's owner. They are the contact when a plugin you expect doesn't show up.